**I changed someone's role and nothing happened**

*Updated a member's role on Claude Enterprise two minutes ago. She says her access looks exactly the same. Shouldn't it be instant?*

Not necessarily. Role changes on Claude Enterprise may take up to 15 minutes to take effect across the platform, so two minutes is well inside the normal window. Members may also need to refresh their browser before the updated access shows. Wait out the 15 minutes, have her refresh, and check again. If you want to review what she has been granted, open the "⋮" menu on her row in Organization settings > Members and select "View effective role."